Enterprise Frontier Safeguards (EFS) is Zero Data Retention (ZDR) for eligible organizations that use Claude's most capable models. Under EFS, Anthropic doesn't retain prompts and responses. Encrypted copies of them, named Sealed Safety Data, go to a bucket in the customer's own cloud account. EFS launched in beta on November 23, 2026 on Claude Platform, Claude Platform on AWS, and Claude Models on Google Cloud (Anthropic managed).